The event history of a Claude Managed Agents session, fetched after a reconnect with `GET /v1/sessions/{id}/events`, can show tool calls in different states. A client should not start a call that already has a result in the history. It also should not start one that its own record shows it began earlier. Every call left after those two checks is one the client should answer.